**Q: If a schema is too big for Claude Mythos Preview, can I dodge the complexity limits by splitting it into several small strict tools?**

Not within one request. The structured outputs complexity limits for Claude Mythos Preview and models numbered 5.5 or lower are measured on the combined total of all strict schemas that a single request carries. A strict tool is one with `strict: true`.

Consider the cap of 24 optional parameters, meaning parameters not listed in `required`. Four strict tools with six optional parameters each add up to 24 and reach the cap, though each tool looks simple when viewed alone. Spreading the same parameters over more tools leaves the sum unchanged. To lower it, make parameters `required` where possible.